**Retrying a plugin deletion after a lost response**

Suppose `DELETE /v1/organizations/plugins/{plugin_id}` gets no response, or a `500` or `503`, and you send it again. If the first attempt went through, nothing is left to delete, and the Plugins API for Claude Enterprise reports the resource as not found. The same happens with `DELETE /v1/organizations/plugins/{plugin_id}/installation_settings/{target}`. Provided the IDs you sent are correct, count the operation as done when the retry returns `404`.